**Q: Which finance plugins did Anthropic build itself for Cowork, and where are they?**

Anthropic developed five finance plugins for Cowork: financial analysis, investment banking, equity research, private equity and wealth management. All five were available in Anthropic's public finance plugin repository when the company published its "Cowork and plugins for finance" announcement. Anthropic says each plugin brings the domain expertise, expected output quality and workflow patterns relevant to how that finance function actually operates. These five are distinct from the LSEG and S&P Global plugins, which partners built, although those sit in the same repository.